One team at Hana's company ships a web dashboard and another ships a desktop app. Both want a panel of past agent conversations, and each was about to design its own history backend around its own front end.

The Claude Agent SDK's session management functions, such as `list_sessions()`, `get_session_messages()` and `fork_session()` in Python (`claude-agent-sdk` v0.1.51 or later), are UI-agnostic. They read and organize transcripts on disk and assume nothing about the screen. Placed behind a FastAPI route or an Electron IPC handler, they form the backend for a session sidebar. The web team's route can return the result of a function like this:

```python
from claude_agent_sdk import list_sessions

def sidebar_rows(directory: str):
    return [
        {"id": s.session_id, "title": s.custom_title or s.summary, "tag": s.tag}
        for s in list_sessions(directory=directory)
    ]
```

The desktop team can do the same in TypeScript, where `@anthropic-ai/claude-agent-sdk` has the same API under camelCase names such as `listSessions`.